The `hillclimb` command of the Claude API skill hands the search for savings to Claude Code. Two conditions govern its use. It is the second step, following the skill's `cost-optimize` command, which profiles token use and applies cost levers with caching first. It also has to be run in the directory that holds your evaluation.

```text
/claude-api hillclimb
```